**Getting Claude to carry context between chats (legacy memory)**

A person who wants Claude to build on earlier conversations, and whose Team or Enterprise organization is among the few still on the legacy memory experience, turns the feature on in their own settings. The path is Settings > Your Claude; people with the older Settings layout go to Settings > Capabilities. An Enterprise member who cannot enable it is subject to an organization-level condition: an Owner has to enable memory for the organization before individual members can use the memory toggle.